**Was Claude for Intune blocked?**

Only one option of a Claude organization's "Mobile app restriction" setting blocks Claude for Intune: "Block all mobile apps". The options "No restriction" and "Block unmanaged apps" do not block it. Anthropic's Compliance API feed at `GET /v1/compliance/activities` expresses this in `current_value`, where false stands for blocked and either true or null stands for not blocked. If `previous_value` is null, no value had ever been saved, so treat it like true. The entry carrying these values in a `ClaudeOrganizationSettingsUpdated` activity has the type `managed_mobile_apps_enabled`.